A gateway address in Claude Tag's **Federated agent access** is an HTTPS host and nothing more. Its domain name needs at least two labels, and it can't carry a path, a port or a trailing slash. `https://gateway.example.com` is a valid example. An address with extra parts draws the field message "Enter only the host, like https://gateway.example.com, with no path, port or trailing slash." The host must also be the public address that the gateway answers on.